Astravue App users can handle several kinds of ongoing project work inside a Claude conversation. The app's Claude marketplace listing says a user can track overdue work, review blockers and dependencies, log time, and manage checklists and comments. It also offers a live view of team workload, and all of this happens without leaving the conversation.